**The default workspace's encryption key and webhook delivery**

The default workspace's encryption key matters to Claude API organization webhooks (beta) when it encrypts an endpoint's name, description or signing secret. Should the key fail under that condition, you might miss every event until it works again. The health record of a customer-owned storage bucket is unaffected: `status.healthy`, which says whether the bucket passed its latest conclusive check, stays up to date throughout.